Mei is a student making a Windows meeting viewer for a capstone project. She has an empty settings structure in front of her and wonders what values a working sample puts there for the web address, the language and logging.

The Zoom plugin in Anthropic's knowledge-work-plugins repository answers this in its Custom UI Video Rendering example for the Zoom Meeting SDK on Windows. The example fills an `InitParam` like this:

```cpp
InitParam initParam;
initParam.strWebDomain = L"https://zoom.us";
initParam.emLanguageID = LANGUAGE_English;
initParam.enableLogByDefault = true;

initParam.obConfigOpts.optionalFeatures = ENABLE_CUSTOMIZED_UI_FLAG;

SDKError err = InitSDK(initParam);
```

The web domain is `L"https://zoom.us"`, the language ID is `LANGUAGE_English`, and `enableLogByDefault` is `true`. Alongside those three sits `ENABLE_CUSTOMIZED_UI_FLAG`, the option that puts the app in Custom UI mode. Mei can set these four fields and then call `InitSDK(initParam)`, which returns an `SDKError`.